A Claude API program that used to authenticate from a profile on disk may start using workload identity federation after an SDK upgrade, if the federation variables are set. The order flipped in TypeScript v1 compared with v0, and in Python v2 compared with v1 setups that had `ANTHROPIC_CONFIG_DIR` set or an `active_config` file. What dropped to last place is the active profile: whichever one `active_config` names, or `default` otherwise. Python v2 users keep it by setting `ANTHROPIC_PROFILE`, which is checked before the federation variables.